Showing what a memory store changes for a Claude Managed Agent means keeping the rest of the setup fixed. The same agent (`$AGENT`) and the same environment (`$ENV`) from the no-memory baseline are therefore reused, and two fresh sessions are created with a single shared store attached to each. One session receives new information, and the other is then asked about it, exactly as in the earlier write and recall tests. This is step 2b, "Repeat §1 with the store attached to both sessions", in the "Agents that remember" workshop in anthropics/cwc-workshops.